Nikolai's nightly job installs several Claude Code plugins on a build machine with nobody at the keyboard. One plugin fails every time: the log shows a command and says it was only displayed, and the step exits `1`. The same line works at his desk after he answers a question.

That plugin needs its install command confirmed, because its marketplace entry runs a command to install it. When stdin or stdout isn't a TTY (an interactive terminal) and neither `-y` nor `--accept-command` is passed, `claude plugin install` refuses the install.

Nikolai has to pass one of the two flags, which can't be combined. `-y` accepts the displayed command, though it is ignored inside a Claude Code session. `--accept-command <sha256>`, which requires Claude Code v2.1.271 or later, accepts the command whose `sha256` an earlier `--json` run reported in `shownCommand`.